**Quick one: is there a Hosted on Azure deployment of Claude Opus 5.6 in Microsoft Foundry?**

No. Microsoft Foundry offers Claude through two hosting options, Hosted on Anthropic and Hosted on Azure, and the model decides which ones you can pick. Claude Opus 5.6 comes only as Hosted on Anthropic. Claude Sonnet 5.6 is offered both ways, so it can run Hosted on Azure or Hosted on Anthropic.

If you go with Sonnet 5.6 Hosted on Azure, note that the server-side web tools are narrower there: web search is limited to the basic `web_search_20250305` version, and web fetch to the basic `web_fetch_20250910` version.